**`/permissions` in Claude Code: finding a rule's origin**

`/permissions` is a command you run inside a Claude Code session, and selecting a permission rule in it shows details that say where the rule is defined. Examples of the origin text:

- `From project local settings`
- `From CLI argument`, for a value passed with `--disallowedTools`
- `From enterprise managed settings`

This helps when a warning row below the startup banner names a faulty rule and you need to know where to correct it.